**GitHub identity options for the Claude Code GitHub Action**

The GitHub identity is what the Claude Code GitHub Action uses to push commits and post comments. When the action runs through a cloud provider, you choose among three identities:

- **Official Claude GitHub App**: install it on the repository if it isn't already there.
- **Custom GitHub App**: an app that you create yourself.
- **`GITHUB_TOKEN`**: GitHub's automatic token, with no app to create or install.

The last option has a limitation: GitHub doesn't trigger your CI workflows on commits made with it.